Anthropic's buying agent is a chat assistant, built on Claude Managed Agents (beta), that takes a prospect from initial interest in Claude to a completed purchase or a hand-off to a sales rep. Carl Johnson, a sales development leader at Anthropic, presented it as a beginning for the company's use of agents with customers. His September 30, 2026 article states: "The buying agent is our first step toward agents across the whole customer relationship."